**4,096 characters of unredacted exception text**

Up to 4,096 characters of a desktop tool's error message or return text reach Claude, and any local paths in them stay visible, because the Claude SDK does no path hiding for the beta computer toolset. An error from your VNC or `xdotool` wrapper could therefore reveal a directory name. Wrap the tool body so exceptions are caught, and substitute wording of your own by raising (Python) or throwing (TypeScript) `ToolError`.